A moving company turns customers' rambling descriptions of their homes into itemized JSON inventories with Claude Opus 5.6. Once in a while a reply doesn't fit the expected shape, and the developer has started writing code to patch such replies by hand.

Patching is the wrong fix. With structured outputs (responses that follow a JSON schema) and strict tool use (tools marked `strict: true`), Claude Opus 5.6 can flag these rare mismatches with the stop reason `schema_enforcement_failed`. It means the response didn't match the schema. The app should discard that response and retry, but only a limited number of times. A cap matters because a retry might not help, for instance when the schema requires a value that the customer's text lacks.

On Amazon Bedrock, the same mismatch arrives as an error instead of that stop reason, so code running there handles it as an error.